**Q: When I set up a Slack channel with settings in a single Claude Tag API call and it errors on the settings, how do I get the channel's ID?**

Read it from the error. The beta Claude Tag API's Set Up Slack Channel endpoint, `POST /v1/organizations/claude_tag/slack_channels`, works in two steps: it sets the channel up, and then it applies `settings`. If the second step is refused, the response you receive is the refusal rather than the channel.

The first step still stands, so the channel stays set up with every setting unset. Its identifier, which starts with `slch_`, is in the error's `details.slack_channel_id`. With that value you can send corrected settings to `POST /v1/organizations/claude_tag/slack_channels/{id}`, the Update Slack Channel endpoint.